The ablation Anthropic's data team called its most useful, in its June 3, 2026 article, was a negative result. The team gave its analytics agent direct grep access to thousands of files of dashboard, transformation and analyst-notebook SQL and verified in transcripts that the agent read them before every answer. Accuracy moved by less than a point in either direction. For about 80% of wrongly answered questions the answer was in the corpus, but its presence didn't predict a correct response. The team concluded that structure, meaning mapping a question to the right entity, was the bottleneck, which redirected months of roadmap.